At month's end, the bookkeeper for a veterinary appointment-notes app splits one large Claude invoice across forty clinics by hand, and several clinics have asked to pay for their own usage directly. Linked billing, a beta feature of Claude Platform OAuth on the Claude API, covers this. The app first links a clinic: someone with the Admin or Billing role in the clinic's Claude organization approves it on `auth.claude.com`. The app then bills requests to that clinic, which pays at its own rates.

Anthropic's guide "Link and bill a customer" covers both steps and begins with a test customer, so the team can follow it before approaching a real clinic. Only requests that send `billing_policy` need the beta header `user-profiles-billing-2026-10-01`. Endpoints, parameters and behavior can change during the beta, and the service might not be suitable for production use.